**Sandbox paths too long on a Mac**

*Long-time Claude Code user on macOS with a lot of old git worktrees lying around. I'm now getting `too long for macOS, which limits their total size`. A teammate got `one path in the sandbox's rules is longer than macOS accepts`. What do we each do?*

Each of you should follow the fix written in your own message. Typical fixes are shortening a path list or removing git worktrees you no longer use.

The two messages describe different macOS limits. Yours concerns a cap on total size, while your teammate's concerns a single path in the sandbox's rules that is too long. Read the full text before changing anything, because Claude Code names the step that fits the case. If yours mentions worktrees, clear out the unused ones.